**Someone retired a few old cost codes from a tag key's list and added new ones. What shows up in the Compliance API for that?**

Edits to the list of values that a Claude project tag key accepts are recorded as `claude_project_tag_key_values_updated`. You can filter for them:

```
GET /v1/compliance/activities?activity_types[]=claude_project_tag_key_values_updated
```

Each activity names the key in `claude_project_tag_key_id`, a tagged ID such as `"tkey_01Ab..."`, and reports three numbers. `added_count` is how many values were added to the list, `archived_count` is how many were archived from it, and `unarchived_count` is how many archived values were put back. Retired cost codes count toward `archived_count` and new ones toward `added_count`. The activity describes the change through these counts and has no field that lists the individual values.